**Q: Before I blame my app code, can I test my Zoom server-to-server credentials from a terminal? What does the request look like?**

You can. The WebSockets preflight runbook in the partner-built Zoom plugin for Claude (anthropics/knowledge-work-plugins) validates an S2S (server-to-server) token request with this curl command:

```bash
curl -X POST "https://zoom.us/oauth/token" \
  -H "Authorization: Basic $(printf '%s:%s' "$ZOOM_CLIENT_ID" "$ZOOM_CLIENT_SECRET" | base64)" \
  -H "Content-Type: application/x-www-form-urlencoded" \
  -d "grant_type=account_credentials&account_id=$ZOOM_ACCOUNT_ID"
```

The `Authorization: Basic` header carries the client ID and client secret joined by a colon and base64-encoded. The body is form-encoded, with `grant_type=account_credentials` and your account ID. According to the runbook, the response should be JSON containing `access_token`.